**Q: Melbourne and Osaka both serve Claude on Bedrock, so hosted agents should run there as well, right?**

Neither region is on the list for Claude Managed Agents. On Amazon Bedrock, Managed Agents is available in 14 AWS regions, compared with 27 for the Messages API on `bedrock-mantle`, so check the two lists separately.

- Americas: `us-east-1`, `us-east-2`, `us-west-2`, `ca-central-1`, `sa-east-1`
- Europe: `eu-central-1`, `eu-north-1`, `eu-west-1`, `eu-west-2`
- Asia Pacific: `ap-northeast-1`, `ap-northeast-2`, `ap-south-1`, `ap-southeast-1`, `ap-southeast-2`

Melbourne (`ap-southeast-4`) and Osaka (`ap-northeast-3`) are absent. In the same countries, Sydney (`ap-southeast-2`) and Tokyo (`ap-northeast-1`) do offer Claude Managed Agents.